**Worked Example: One Bakery Announcement with the JuzPost Plugin**

Suppose a bakery owner wants to announce new weekend hours on LinkedIn without leaving Claude. She uses JuzPost - Social Media Scheduler, a plugin from the Claude marketplace for scheduling and publishing posts from Claude. LinkedIn is one of its supported platforms, alongside YouTube, Instagram, Facebook, TikTok, X, Pinterest, Bluesky, Threads, Tumblr and WordPress.

The plugin ships with a connector named Juzpost, which is its link to www.juzpost.com. It also has two skills, setup and social-media-scheduler, and two commands, `/post` and `/queue`. A command is identified by the slash at the start of its name. This example relies on the two commands.

**Writing and scheduling.** She runs `/post` and supplies a short brief about the new hours. A brief is all that the command starts from: it drafts a single social media post and schedules it with JuzPost. Confirmation comes before the scheduling, so the post is scheduled only after she has confirmed it. Because `/post` is described as handling one post, it suits an announcement like this one.

**Checking on it.** Later she runs `/queue` to see the JuzPost queue. Three kinds of post appear there: scheduled, failed and draft. A post that she has scheduled belongs to the first group. If a post had failed, `/queue` would list it along with the reason for the failure.